How big is "not much"? A developer on a subtitle-translation service built on Claude has been burned before, when a colleague added test data to the repo on a guess and clones slowed to a crawl. She refuses to approve saving the new quality check without real numbers.

The claude-api skill's `/claude-api build-eval` workflow supplies them before asking. At the end, it counts files and bytes under `.claude/hillclimb/<flow>/`, once with the `traces/` transcript folder and once without, and adds the runner and input files wherever they live in the project. The options then quote the actual figures: "N files, ~X MB" for committing the eval alone, and "M files, ~Y MB" for committing it together with its transcripts. With both totals side by side, she can see what the transcripts would add and pick between those two or not committing.